# Finding sessions that users revoked

When a user revokes one particular session, the Compliance API activity feed lists the event under the type `session_revoked`. The feed covers the authenticated tenant, meaning the caller's parent organization or, for an organization with no parent, the organization itself. This request narrows the results to those events:

```
GET /v1/compliance/activities?activity_types[]=session_revoked
```

The `activity_types[]` parameter cannot be used together with `exclude_activity_types[]`.